**Newest first or oldest first when pulling Claude Academy enrollments in Python?**

*My instinct says newest first, but this job will run repeatedly.*

Go oldest first, sorted by update time. With the Anthropic Python SDK, the Admin API call looks like this:

```python
import anthropic

client = anthropic.Anthropic()

enrollments = client.organization.academy.enrollments.list(
    order_by="updated_at", order="asc", limit=1000
)
```

The list begins with the enrollment (one member's record in one course) that changed longest ago. That order suits a repeating job because the next run can start at the last enrollment you read and fetch what changed since. The request needs an Enterprise Admin API key with the `read:academy` scope, in a Claude Enterprise organization without HIPAA readiness enabled.